Three parts of the Claude Enterprise MCP tunnel stack ship in only two container images. The setup component and the stack's own proxy, `mcp-proxy`, share a single image, while the tunnel client has one to itself. The shared image is named `tunnel-gateway`, and the second is named `tunnel-client`. A change that the setup component needs in its image is therefore made to `tunnel-gateway`.